**The `ce-connectors-2026-09-16` beta header**

`anthropic-beta: ce-connectors-2026-09-16` is the header that every request to the Claude API's Deny Connector Request endpoint must include. That endpoint, `POST /v1/organizations/connector_requests/{directory_connector_id}/deny`, denies the members waiting on one directory connector and belongs to the beta Connectors API. If the header is missing, the response is `404`, exactly as if the endpoint did not exist. The Connectors API is limited to Claude Enterprise organizations and excludes both Claude Platform (Claude Console) organizations and organizations with HIPAA readiness enabled.